**Adding the apt repo isn't working for me on Debian 12. Can I just grab an installer file for the Claude desktop app?**

Yes. If you can't install the Claude desktop app on Linux (currently in beta) through Anthropic's apt repository, download the `.deb` package, the Debian installer file, straight from that repository. This command reads the repository index, picks the newest Claude Desktop package for your machine's architecture, and saves it in the directory you run it from:

```bash
curl -fLO "https://downloads.claude.ai/claude-desktop/apt/stable/$(curl -s "https://downloads.claude.ai/claude-desktop/apt/stable/dists/stable/main/binary-$(dpkg --print-architecture)/Packages" | grep '^Filename: pool/main/c/claude-desktop/claude-desktop_' | sort -V | tail -n 1 | cut -d' ' -f2)"
```

You don't have to type a version number or architecture, because the command works out both. Packages exist only for `amd64` and `arm64`.